When a 95% interval crosses zero, the measurement does not establish a lead. Against Claude Sonnet 5.5 at `high` effort over 50 research tasks, with refused or stopped attempts as 0, Claude Opus 5.5 at `medium` differed by -2.2 points (-7.6 to 3.2) and Claude Fable 5.1 at `high` by 0.2 (-5.5 to 5.9). On the 44 fully graded tasks their leads were measurable, at 2.4 (1.0 to 3.8) and 5.2 (4.0 to 6.5), and Fable 5.1 topped Opus 5.5 by 2.8 (1.4 to 4.3). These comparisons come from Anthropic's DeepResearch Bench II runs.